"Invalid `signature` in `thinking` block" is wording from a Claude API 400 `invalid_request_error`. It means that a thinking block the model produced earlier, and that the application sent back in its message history, failed the prefix check. The full message begins with the position of the first block that failed:

```text
messages.{i}.content.{j}: Invalid `signature` in `thinking` block. The block is bound to a different conversation. Remove the block, or set `thinking.block_binding.prefix_mismatch_behavior` to "drop_block".
```

Diagnosis is a comparison. Check `system`, `tools`, and the messages that come before the block against what was sent when the model produced it.